**RTMS and S3 credentials as Scribe pipeline failure points**

The Scribe Transcription Pipeline use case in the partner-built Zoom plugin for Claude lists common failure points for pipelines built on Zoom AI Services Scribe. Two of them concern archive and batch work. One is choosing RTMS for offline archive transcription; the plugin's `rtms` skill is for live media streams. The other is expired S3 credentials for batch jobs, the mode used for long recordings or many files.